Time savings from a chat end when you walk away, because each step waits on your direction. The alternative is to delegate an entire workflow and then check whether its output can be trusted, which is called agentic work. Scientists practice it by producing a weekly field-reporting agent and a tested skill that handles part of their work the way they would. The lessons are titled "Learn to work agentically" in the beta Claude Academy course AI Fluency for Scientists.